Kwame, a DevOps engineer, plans to let Claude Code tidy up deployment scripts on cloud infrastructure while he travels. At his desk the job uses an MCP server he added for himself, an AWS SSO login, and a couple of outside services.

A Claude Code cloud session starts from a fresh clone of the repository, so each of those needs checking:

- MCP servers added at local or user scope are saved in `~/.claude.json` on his machine and stay there.
- An interactive sign-in such as AWS SSO needs a browser-based login, which can't run in a cloud session.
- Network access is limited by default, so services the cloud VM isn't allowed to call are out of reach.

Gaps in code or configuration close when he pushes his commits and commits his own configuration to the repo. For the sign-in, he needs Remote Control, with his computer left on.